# Three kinds of remembered call in sec-default, compared

To stop a person's installed mod from carrying out a call before it is allowed, Claude Code's sec-default mod keeps a memory of calls. Three kinds are handled differently.

| | Ordinary model call | REPL script from the model | A plugin's `$.agent.call` |
| --- | --- | --- | --- |
| Released when | At `tool.run`, ahead of the hooks beneath, with an earlier one like it | At the person's next prompt, allowed or not | By its allow, which clears and excuses that plugin's own calls alone |
| Held until the next prompt | If refused, answered by a hook, dropped, rewritten away or routed to another machine | Always | If made under a tool's alias |
| A match is | Checked on the rules; refused unless allowed | Refused with no rule asked | Looked for in every person's mod but the maker |

A REPL script is stricter because an allow of a script rests on the session checking the calls the script makes. A mod passes such a script on with `next`.

A plugin's `$.agent.call` is remembered starting from the `agent.call` event, and each maker's newest 256 are kept.

A prompt that the person queues while a call is under way does not count as the clearing prompt: neither the call nor what was rewritten away from it is released.

The memory has bounds, which the sec-default README lists as known limits. Calls older than the newest 256 fall outside it, as does what an input holds past its first 10,000 values and what a held child was sent ahead of its newest 65,536 characters. Reloading sec-default makes it forget what it remembered. The model's text and thinking are not calls, and the rules consulted are the session's, not a subagent's own.